**Q: I assumed `name` was mandatory whenever I update a Claude API Workspace. I only want a new color, though. Do I have to send the name too?**

No, `name` isn't required. In the Update Workspace endpoint (`POST /v1/organizations/workspaces/{workspace_id}`), every body parameter is optional. There are six of them:

- `data_residency`: data residency configuration
- `display_color`: the hex color shown in the Anthropic Console
- `external_key_id`: a customer-managed encryption key configuration
- `name`: the Workspace's name
- `tags`: user-defined string key-value pairs
- `user_profile_id`: a user profile to attach

A body containing only the color is therefore valid:

```json
{"display_color": "#6C5BB9"}
```

Be careful with `external_key_id` and `user_profile_id`, because neither can be replaced or removed after it is set.